Guessing has cost a developer at a mattress company an afternoon. He is moving a shopping assistant from his local setup to the company's cloud provider, he has searched the code for the spot that chooses the provider, and he is unsure how the model's name must be written there.

His assistant is built on Claude for commerce, Anthropic's open-source blueprint for shopping and merchant agents, and its repository includes a deployment guide that answers both questions. The guide shows where each runtime path (the Messages API, the Claude Agent SDK, or Claude Managed Agents) selects its platform and which model ID format each expects. He should confirm his path first: the Messages API and Agent SDK runtimes can target the Claude API, Amazon Bedrock, Claude Models on Google Cloud (Google managed), Microsoft Foundry, or his own gateway, whereas Claude Managed Agents runs on the Claude API.